Recovery from `stop_reason: "schema_enforcement_failed"`, which Claude Opus 5.6 and Claude Sonnet 5.6 return when a structured output never matches its JSON schema, takes two steps. First drop the entire Claude API response: its `content` can be empty, its JSON can be cut short, and its tool calls must not run. Then send the request again, which can succeed. On a message thread, the second attempt goes out as a new thread. Expect that server tools can run again during the resend.